The Epilepsy Foundation is a nonprofit that serves people with epilepsy across the United States. Its mission is to ensure that no one faces epilepsy alone. The Foundation offers a public assistant called Sage, an AI epilepsy assistant powered by Claude. Sage draws its answers only from content the Foundation has medically reviewed, and when it has no answer to a question it says so instead of guessing.